The cold-start-interview skill in the `product-legal` plugin of Anthropic's claude-for-legal repository tells Claude not to pre-populate the interview from personal memory. That rules out the home-directory `~/CLAUDE.md`, `~/user.md`, personal Claude history and other conversations. The only inputs are the user's typed answers and the documents they point at or paste in. If something relevant came up earlier in the same conversation, such as the company's name, Claude is to ask before using it. Nothing enters the configuration unless the user types or approves it.